**Design note: a trace destination for a Claude Managed Agents service**

*Context.* Our service runs Claude Managed Agents sessions, and we plan to trace them with OpenTelemetry (OTel), the vendor-neutral standard that the Claude API supports. A trace is the whole record of one request, and we want one for each run so that we can debug slow or failed work and build evals. Managed Agents turns appear with API tracing, which is available on the Claude API, Claude Platform on AWS, and Claude Models on Google Cloud (Anthropic managed), and which needs Admin permission.

*Candidates.* We limited the review to Anthropic partner platforms that describe themselves in terms of agents or AI evaluation. Every one of them can take Claude OTel traces.

- **Amazon CloudWatch Omni** accepts the traces over the OpenTelemetry Protocol (OTLP). Its stated purpose spans four activities for agents: building, observing, evaluating, and optimizing.
- **Braintrust** calls its approach to agents active observability.
- **Arize AI** unifies observability with evaluation for AI.
- **Raindrop** pairs agent monitoring with simulations.
- **Splunk** adds securing agents to observing and evaluating them.
- **Sentry** targets debugging, for both broken code and agents that misbehave.
- **LangSmith** is a platform for agent engineering.
- **Langfuse** does agent observability and evaluation, and it is open source.

*Narrowing.* Evals are our main goal. Four candidates mention evaluation explicitly: Amazon CloudWatch Omni, Arize AI, Splunk, and Langfuse. Those four move to a trial, beginning with each partner's integration guide for Claude traces.